Cache reads can cut both the time and the cost of delegated work on Claude Fable 5 when the agent handling one subtask carries its context over to the next. That arrangement also keeps the slowest helper from holding up the whole run. Agents that retain their context across subtasks in this way are long-lived subagents.